To debug faster, a board-game retailer's developers ask for permission to view everything in the namespace that hosts claude.ai's link to their inventory server. One argues that generating the signing key themselves, rather than letting the installer do it, would make this safe.

It wouldn't. In a Claude Enterprise MCP tunnel on Kubernetes, a certificate authority (CA) key that is in the deployment can be read by anyone able to read the namespace's Secrets. Only the location differs:

| Option | Secret holding the CA key |
| --- | --- |
| Setup token | `mcp-tunnel`, where the setup component stores its CA along with the server certificate |
| Your own CA | `tunnel-ca`, which you create |

Granting those developers read access to Secrets therefore hands them the key under either option. If the key must stay out of the deployment, choose "Your own server certificate", where you issue and renew the certificate yourself.